# Local Widgets in MCPB Servers

An MCP app is an MCP (Model Context Protocol) server that offers interactive UI widgets, such as forms, pickers and confirm dialogs, rendered inline in chat. An MCPB is a local server bundled with its runtime in a `.mcpb` file. According to the `build-mcpb` skill in the mcp-server-dev plugin (anthropics/claude-plugins-official), the two combine freely: the widget mechanism does not depend on the transport, and an MCPB server can serve UI resources just as a remote MCP app can. Authors learn widget writing from the `build-mcp-app` skill, whose material applies unchanged. The sole difference is that the server runs on the user's computer.

Consider one of the skill's examples, a file picker that browses the actual disk (another is a dialog controlling a native app). The server behind that picker touches the filesystem, and the manifest cannot confine it, because MCPB manifests have no filesystem or network scoping. Such limits belong in the tool handlers. Since the platform imposes no restriction, the skill requires that each path be validated and each spawned process be on an allowlist.

Two reference files support this work. `references/local-security.md`, which the skill treats as mandatory, addresses path traversal, sandboxing and least privilege. `references/manifest-schema.md` documents every field of `manifest.json`.

A packed bundle is signed for distribution by passing its path to the `sign` command, as in this example:

```bash
npx @anthropic-ai/mcpb sign dist/local-files.mcpb
```

To install it, a user drags the `.mcpb` file onto Claude Desktop.